# Facilitator's plan: a lunchtime workshop on Agent Skills in the Claude API

**Goal.** Each attendee finishes the Agent Skills API quickstart, a tutorial sized at under 10 minutes. Agent Skills give Claude specialized expertise for tasks such as creating documents. The exercise produces a PowerPoint presentation: attendees list the available Skills first, then enable Skills, make a request and access the file that Claude generated.

**What to ask people to bring.** Everyone needs a Claude Console account, which they can create at platform.claude.com, and basic familiarity with making API requests. A client SDK for their language works, but nobody has to install one, because `curl` and `jq` are an accepted substitute.

**Authentication.** Attendees are doing local development on laptops, so the recommended method is signing in with the `ant` CLI by running `ant auth login`. Someone will probably ask about pipelines. The answer is that code in CI, or on a server with an identity provider, should use Workload Identity Federation instead.

**Install commands for the whiteboard.**

```bash
# macOS, Linux, WSL
curl -fsSL https://platform.claude.com/install/ant.sh | sh

# macOS with Homebrew
brew install anthropics/tap/ant

# From source; requires Go 1.26.11 or later
go install github.com/anthropics/anthropic-cli/v2/cmd/ant@latest
```

**Windows table.** Seat Windows users together and have them open Windows Subsystem for Linux (WSL), where the curl command installs the CLI. Warn them before they start: after signing in with the CLI inside WSL, they should run their code inside WSL as well, because that is how the code finds the sign-in.